`secp384r1` is the name of the P-384 curve, and enabling it is one of two fixes for a client that cannot complete a P-384 TLS handshake. The other, recommended fix is enabling TLS 1.3, which the Claude API will require in the future. To learn whether either is needed, request `https://code.claude.com/docs`, a URL that uses P-384, through the same client, proxy, and TLS settings used for Claude. A failure such as `wrong curve` shows that a fix is needed.